**Zoom CRC API Connector scopes**

API Connector is one of the endpoint groups of Zoom's Conference Room Connector (CRC). The Zoom plugin's granular OAuth scopes reference assigns these scopes to the connector itself, each completed with `:admin` or `:master`:

```
crc:read:apiconnector         (get)
crc:read:list_apiconnectors   (list)
crc:write:apiconnector        (create)
crc:update:apiconnector       (update)
crc:delete:apiconnector       (delete)
```

A full scope therefore looks like `crc:delete:apiconnector:master`.